**Running the same setup script again**

A script that writes a description to an agent can run a second time without growing the agent's history. Agents in the Claude Managed Agents beta gain a version only when their configuration changes. If this Python call repeats a description that is already stored, the printed number is the version the agent already had:

```python
unconditional_agent = client.beta.agents.update(
    agent.id,
    description="Writes and reviews code.",
)

print(f"New version: {unconditional_agent.version}")
```

The behavior is called no-op detection.